The managed policy CLAUDE.md in Claude Code holds organization-wide instructions managed by IT/DevOps and is shared with all users in the organization. Typical contents are company coding standards, security policies and compliance requirements. Its location depends on the platform:

| Platform | Path |
| - | - |
| macOS | `/Library/Application Support/ClaudeCode/CLAUDE.md` |
| Linux and WSL | `/etc/claude-code/CLAUDE.md` |
| Windows | `C:\Program Files\ClaudeCode\CLAUDE.md` |